`max_input_tokens` and `max_tokens` are the two size fields on a model object returned by the Claude Models API. The first, `max_input_tokens`, gives the model's context window. The second, `max_tokens`, gives the maximum number of output tokens for that model. Both values are integers. In the Anthropic Python SDK they are read as attributes of the object that `client.models.retrieve()` returns, shown here for Claude Opus 4.8:

```python
m = client.models.retrieve("claude-opus-4-8")
m.max_input_tokens   # context window (int)
m.max_tokens         # max output tokens (int)
```